Over several weekends, a freelance developer named Oluwaseun built his own harness around a model. It has a function for opening files, another for applying changes, code that tries failed calls again and code that manages the growing conversation. Maintaining it now takes more time than the client work it was meant to speed up.

The Claude Agent SDK, available for Python and TypeScript, takes over those jobs. It handles orchestration, tool execution, context management and retries. What sets it apart is that Claude executes tools directly instead of asking the developer to implement them. Oluwaseun's code calls `query`, the SDK's entry point, and consumes the stream of messages that comes back.

```typescript
import { query } from "@anthropic-ai/claude-agent-sdk";

for await (const message of query({
  prompt: "Review utils.py for bugs that would cause crashes. Fix any issues you find.",
  options: { allowedTools: ["Read", "Glob"], permissionMode: "acceptEdits" }
})) {
  console.log(message);
}
```

This TypeScript script contains no file-reading or file-editing code of his own.